**Fixing a regulatory filter that is set wrong**

When a regulatory digest is being filtered incorrectly, the remedy is a manual edit to `~/.claude/plugins/config/claude-for-legal/regulatory-legal/CLAUDE.md`, the file that holds the materiality threshold. The feed check itself will not adjust that setting. Changing the threshold is explicitly outside the scope of `reg-feed-watcher`, the skill in the regulatory-legal plugin of Anthropic's claude-for-legal repository that reads the value and sorts items by it.